`setSpeakingLanguage()` sets the language that the user is speaking during live transcription in the Zoom Video SDK for Web. It is an awaited method of the transcription client, which comes from `client.getLiveTranscriptionClient()`. The example in the Zoom plugin's transcription guide passes it `LiveTranscriptionLanguage.English`, after importing `LiveTranscriptionLanguage` from the `@zoom/videosdk` package.

```javascript
import { LiveTranscriptionLanguage } from '@zoom/videosdk';

// Set the language you're speaking
await transcriptionClient.setSpeakingLanguage(
  LiveTranscriptionLanguage.English
);
```